The `tool.list` hook of Claude Code's sec-default mod, which guards the organization's entries in the session's tool pool, matches by name and reads no tool's schema. It catches its own errors: whatever fails after it has the organization's listing, that listing stands. Only with that listing unread does it refuse, and the engine then keeps the answer that stood. The guard holds on the listing alone. A person's `tool.call` hook still runs above an organization's on a tool that organization added.